A property manager has written Claude one long set of instructions for tenant letters, and half of it covers rare cases such as storm damage and early move-outs. The everyday rules are getting buried.

A custom Claude skill is a directory whose core is a skill.md file, and the directory can hold more files. When there is too much for skill.md, such as sections that apply only to specific scenarios, that content goes into an additional file, for example REFERENCE.md. He moves the rare cases there and adds a pointer in skill.md:

```
## Resources
See REFERENCE.md for storm damage and early move-out letters.
```

Referencing the file helps Claude decide whether it needs to access it while executing the skill. Skills need code execution enabled and are offered on Free, Pro, Max, Ultra, Team and Enterprise plans.